A software architect reviews a month of AI-written changes. Each looks reasonable alone, yet the system no longer follows the design her team agreed on.

Zingage met this problem. Co-founder and CEO Victor Hunt said in Anthropic's "The Claude Code guide for startups" (August 20, 2026) that early on the team gave Claude full autonomy. In his account, which names no model version, it "shipped plausible code fast," but "it drifted from our architecture in ways that looked right but weren't."

The team responded by writing down every invariant. Hunt listed what that covered: how they frame problems, what has to be true no matter what, and how to prove something works instead of trusting a confident answer. He called the result "567 lines of how this team thinks." The architect can take Hunt's three headings as a starting outline for her own team's written rules.